### The `allow_remote_sessions` policy in Claude Code

`allow_remote_sessions` is an organization policy for Claude Code cloud sessions. When it is off, running `claude --cloud <session-id>` to reach an existing cloud session fails with this error:

```text
Cloud sessions are disabled by your organization's policy. Contact your organization admin to enable them.
```

A message that instead names a credential the session is using is a separate case, connected to cloud sessions using your claude.ai login.